A data analyst in Sydney is writing a backfill script for a history of artifact creation at her university. Her first draft formats days as `01/09/2026`, uses local time and starts the loop in late 2025.

All three choices need fixing for Get Artifact Activity, the beta Claude API endpoint `GET /v1/organizations/analytics/artifacts`. Its `date` query parameter is required and names the single day to report on. The value is a UTC date in YYYY-MM-DD format, so 1 September 2026 is written `2026-09-01` and refers to the UTC day, not the Sydney day. The earliest allowed value is 2026-01-01, so the loop should begin there:

```bash
curl -G https://api.anthropic.com/v1/organizations/analytics/artifacts \
    -H "Authorization: Bearer $ANTHROPIC_API_KEY" \
    -d 'date=2026-01-01'
```

The key needs the `read:analytics` scope.